**Giving Claude its own Google Cloud identity for BigQuery**

Before Claude can query BigQuery from Claude Tag, it needs a credential that belongs to the agent and not to a person. The admin goes to the Google Cloud project where the BigQuery data lives and sets up a service account there that is dedicated to the agent, then generates a key for it in JSON format. That JSON service-account key is the credential for the Claude Tag BigQuery connector.